On her first on-call shift, Nadia finds two runbook steps with no code attached. One says to look up the access string for a Claude Platform resource, and the other says to swap it out. She guessed that the lookup was a GET request.

Those steps concern a tunnel's token, and the Anthropic Python SDK has a beta method for each on `client.beta.tunnels`. The lookup is `reveal_token(tunnel_id)`, which calls POST /v1/tunnels/{tunnel_id}/reveal_token, so her guess about GET was wrong. The swap is `rotate_token(tunnel_id, **params)`, which calls POST /v1/tunnels/{tunnel_id}/rotate_token.

```python
# client: Anthropic Python SDK client; params: the request parameters
token = client.beta.tunnels.reveal_token(tunnel_id)
token = client.beta.tunnels.rotate_token(tunnel_id, **params)
```

Both methods return a `BetaTunnelToken`. Their signatures differ in that `rotate_token` accepts request parameters after the tunnel's identifier, while `reveal_token` is listed with `tunnel_id` alone.